**Q: Who can switch someone to the Custom role in Claude Enterprise? I've got hundreds of people to move.**

Owners, Primary Owners, and custom roles with the User Management permission set to "Can manage" can change member roles. For one person, find the member, open their role dropdown, and pick "Custom," the role whose access comes entirely from the custom roles on the member's groups. For hundreds of people, use group mappings to map an identity provider (IdP) group to "Custom," which assigns it at scale. If you provision with SCIM directory sync and group mappings are enabled, the mapping controls roles, and a manually set "Custom" reverts to the mapped role at the next full sync.